**For a summary slide I want a single total per Claude model, not thirty daily rows. Must I add them up myself? And what else can I slice by?**

There's no need to add anything. On `GET /v1/organizations/analytics/usage`, keep `group_by[]=model` and omit `time_bucket_width`. The response then holds one row per model covering the whole range.

Other grouping dimensions of this Usage and Cost Analytics endpoint include `context_window`, `service_tier`, `workspace_id` and `api_key_id`. One restriction applies: a Claude Enterprise organization can't split by service tier, workspace or API key, so those three breakdowns are unavailable there.